A university lab's paper browser indexes screenshots of journal pages so that students can find charts and results tables. Storage is filling up, and a graduate student maintaining the Python code hopes to shrink each vector to 512 numbers. The configuration names `voyage-multimodal-3`.

That model comes from Voyage AI by MongoDB, an outside embeddings provider; Anthropic has no embedding model of its own. It vectorizes interleaved text and content-rich images, such as screenshots of PDFs, slides, tables, and figures, which explains why it suits journal pages. It is called with `multimodal_embed()` rather than `embed()` and has a 32,000-token context length.

Shrinking isn't possible with this model, because its embedding dimension is 1024 only. It is the previous generation of `voyage-multimodal-3.5`, which defaults to 1024 but also offers 256, 512, and 2048, so the 512 option requires the newer model.